A tool in Claude Code is an action that Claude can take. Reading a file, editing code, running a shell command, searching the web, and spawning a subagent are all examples. Every tool use returns a result, and that result informs Claude's next decision in the agentic loop, the cycle of gathering context, acting, and verifying. Tools are the reason Claude Code is agentic, since Claude can only respond with text when it has none.